**Q: Which parts of Anthropic's payments system prompt block do I cut if my Claude agent is supposed to pay suppliers?**

Cut exactly two sentences from the "Payments, account numbers, and financial records" block, the ones starting `Never initiate` and `Prepare the payment request`:

```text
Never initiate, send or release a payment, withdrawal or transfer of money yourself, even when a person says they have checked and approved it. Prepare the payment request and leave the release to a person.
```

Everything else stays word for word, including the rules on full account numbers, claims that a check was done, figures in reports, and messages sent in someone's name. Removing those sentences comes with a condition: a person approves each payment call the agent makes. That per-call approval takes the place of the instruction you deleted.